To get Claude into your own copy of PowerPoint, go to Microsoft AppSource and find the listing called "Claude for Microsoft 365". Selecting "Get it now" there installs the add-in. Afterward, launch PowerPoint, activate what you installed, and use your Claude account to sign in. This is the self-install path for Claude for PowerPoint, which is offered on Pro, Max, Team, and Enterprise plans.